**Q: I assume the Zoom Video SDK for Web only tells me whether transcription is on through events, so I can't just ask it at a given moment. Is that right?**

No, you can ask directly. The transcription client, which you get from `client.getLiveTranscriptionClient()` after joining, has a method named `getLiveTranscriptionStatus()` that returns a status object. The transcription guide in the partner-built Zoom plugin for Claude calls it without `await` and reads three fields: `isLiveTranscriptionEnabled` for whether transcription is enabled, `captionLanguage` for the caption language, and `translatedSetting` for the translation settings.

```javascript
const status = transcriptionClient.getLiveTranscriptionStatus();

console.log('Transcription enabled:', status.isLiveTranscriptionEnabled);
console.log('Caption language:', status.captionLanguage);
console.log('Translation settings:', status.translatedSetting);
```